**Q: I ran the one-command Entra registration for the local Microsoft 365 connector in Azure Cloud Shell. Is the Microsoft side finished now?**

One task remains. For the local Microsoft 365 connector in Claude Desktop on 3P, the command does three things: it registers the Microsoft Entra app, approves the app's permissions for everyone in your organization, and prints the tenant ID and client ID that the connector's entry uses.

It does not protect against device-code phishing. You still need to apply a tenant Conditional Access policy that blocks the device-code authentication flow. Scope that policy to All resources, not to the app registration that the command created.